# Too many alerts about things that don't matter

An energy company's regulatory counsel keeps seeing items flagged as worth reviewing that he considers noise. He expects the tool to notice and tighten its own filter.

The reg-feed-watcher skill in the regulatory-legal plugin from Anthropic's claude-for-legal repository won't do that. It filters regulatory feed items by a materiality threshold, the user's setting for what counts as important, and changing that threshold is explicitly among the things the skill does not do. It applies the threshold it finds in the configuration.

When the filter is wrong, letting too much through or screening out too much, the fix belongs to the user. He opens this file and adjusts the threshold himself:

```
~/.claude/plugins/config/claude-for-legal/regulatory-legal/CLAUDE.md
```

The skill reads the threshold from that file each time it loads its context.